The Parameter Inventory is Phase 1 of the Parameter Fixation Strategy workflow in the scientific-problem-selection skill of Anthropic's Bio-Research plugin. It is allotted 10 minutes. The scientist goes through six parameters of the current project idea (system, question, tool/method, application, timeline and resources) and marks each as FIXED, meaning it must stay, or FLOATING, meaning it could change. The fixed ones are then counted, and a count above two suggests the problem may be over-constrained.